**Q: Cost basis in TRES Finance onboarding: which skill, and what does it cover?**

Step 5 (Cost Basis) of the `tres-onboarding` skill, part of the TRES Finance plugin for Claude Code, invokes `tres-cost-basis`. That skill walks you through selecting a cost basis strategy if one is needed, and it triggers the cost basis calculation. It surfaces the results per asset, along with any financial issues. As needed, it also covers reevaluations, spec-ID rules and related cost basis operations. The onboarding skill holds no low-level logic of its own, so `tres-cost-basis` handles these details. In the eight-step sequence, cost basis follows reconciliation (Step 4) and precedes the export of unidentified addresses (Step 6).